An operations team is building an incident-triage tool on Claude Platform on AWS. It has a chat panel for quick questions and an agent that investigates outages. Their prototype elsewhere used a Mythos model, and they need to know what to choose so that Claude reasons harder on tangled incidents.

Adaptive thinking, where Claude decides per request whether and how long to think, is available on Claude Platform on AWS in both the Messages API and Managed Agents. Both support the same models:

* Claude Fable 5.2, Fable 5.1 and Fable 5
* Claude Opus 5.6, Opus 5.5, Opus 5, Opus 4.8, Opus 4.7 and Opus 4.6
* Claude Sonnet 5.6, Sonnet 5.5, Sonnet 5 and Sonnet 4.6
* Claude Haiku 5.5

No Mythos model is included. The chat panel can send `thinking` as `{"type": "adaptive"}`, while Managed Agents always has it on.